**Why would Google block our people from the Claude Console? We subscribed to Claude Models on Google Cloud (Anthropic managed) through Marketplace, so I thought it counted as a Google app.**

To Google, the Claude Console is a third-party app, so your third-party app policy applies. The relevant setting is **Unconfigured third-party apps**, found in the Google Admin console under **Security > Access and data control > API controls > Settings** and controlled by your Google Workspace or Cloud Identity administrator. With any value other than **Allow users to access any third-party apps**, Google can block people rather than show them the consent screen. They stay locked out of the Claude Console until the administrator allows it. An administrator who restricts Google services might need to allow it as well.